**Q: I was told every marketplace needs a source entry before Claude Code will suggest its plugins. What repo do I put down for Anthropic's official one?**

None, because the official Anthropic marketplace is the exception. In Claude Code managed settings, an administrator allowlists it by name alone:

```json
{
  "pluginSuggestionMarketplaces": ["claude-plugins-official"]
}
```

The source declaration, made in `extraKnownMarketplaces` or `strictKnownMarketplaces`, is required for other marketplaces, where it stops an unrelated source from registering under an allowlisted name. The official marketplace's name can only register from the official Anthropic source, so no declaration is needed. The allowlist entry itself is still required: in the terminal, users see no suggestions from a marketplace until its name is in `pluginSuggestionMarketplaces`.